Two developers at the same agency ask Claude to read the same reference page while working on code. It succeeds on one laptop and fails on the other. Both use Code sessions in Claude Desktop on Claude for Government, and the agency's network blocks `*.anthropic.com`.

The app version is the first thing to compare. On Claude Desktop versions earlier than 1.37937.0, web fetch in Code sessions first sends the page's hostname to `api.anthropic.com`, and the fetch fails where that host is blocked. Sign-in and model inference use no hosts under that domain, so the older laptop can still sign in and get answers.

The remedy is to move the older laptop to version 1.37937.0 or later. Automatic updates also use hosts under claude.ai and anthropic.com, so an agency that blocks these domains distributes the update itself.